# Running the Ruby MCP client for the first time

The Model Context Protocol (MCP) "Build an MCP client" tutorial includes a Ruby command-line chatbot, `client.rb`, that connects to an MCP server and lets Claude use that server's tools. These steps cover a first launch.

**1. Pass the server script as the argument.** If you built the Ruby weather server from the MCP server quickstart, the command looks something like this:

```bash
bundle exec ruby client.rb /path/to/weather-server-ruby/weather.rb
```

**2. Get the path right.** A relative path such as `./server/weather.rb` is accepted, but switch to an absolute path if the relative one isn't working. Confirm the file extension as well: `.rb` for Ruby, `.py` for Python, `.js` for Node.js. On Windows, write the path with forward slashes or with escaped (doubled) backslashes:

```bash
bundle exec ruby client.rb C:/projects/mcp-server/weather.rb
bundle exec ruby client.rb C:\\projects\\mcp-server\\weather.rb
```

**3. Watch the startup sequence.** The client connects to the server you named, lists the tools that server offers, and then opens an interactive chat session. In that session you type queries, see each tool execution, and read Claude's responses.

**4. Wait for the first answer.** The first response might take up to 30 seconds to come back. That time goes to initializing the server, to Claude processing the query, and to running tools. The delay is normal, so leave the process alone during it. Later responses are typically faster.